For token usage or cost figures, the place to go is the Claude Enterprise Analytics API. Those numbers can't be read from a Cowork or Claude Code transcript, because Anthropic's Compliance API includes neither of them in session transcripts. Latency and thinking blocks are absent too. The omission is identical across both session endpoint families, so switching between local session transcripts and remote session transcripts does not reveal any of these four items.